`retry-after` is the header that accompanies the `429` error the Claude API returns when you create user profiles (one record per end customer) faster than the rate limit allows. The limit applies to creation, and there is no cap on how many user profiles an organization holds. Your Anthropic account team can raise it for a bulk registration of an existing customer base, so contact them before you begin.